**Worked example: how many minutes does it take to reach a full Claude API rate limit?**

Suppose a Start tier organization wants to use all 2,000,000 input tokens per minute (ITPM) that it has on Claude Haiku 5.5. A ramp limit, which caps how quickly token usage on a model can grow, decides the pace. Any model can have one.

The rule is that the ramp limit equals the organization's highest per-minute usage of the model in the recent past, plus a step. Assume a recent input peak of 600,000 tokens per minute and a step of 200,000. That step is made up for the arithmetic: real steps differ by model and can change, and a ramp limit error message usually reports the step, the current ramp limit, and the rate limit.

| Minute | Recent peak | Ramp limit |
| --- | --- | --- |
| 1 | 600,000 | 800,000 |
| 2 | 800,000 | 1,000,000 |
| 3 | 1,000,000 | 1,200,000 |
| 7 | 1,800,000 | 2,000,000 |

The table assumes that successful usage climbs a full step each minute, since successful usage is what lifts the limit. At minute 7 the ramp limit meets the rate limit and rises no further.

Three details change the picture in practice:

- Output tokens are counted apart from input tokens, so they need a calculation of their own.
- On a model with fast mode (`speed: "fast"`), fast usage has ramp limits separate from standard-speed usage of that model.
- The climb is not permanent. After a period of lower usage the ramp limit comes back down, though never below a starting amount, even for a model the organization hasn't called recently. That amount also varies by model and can change.